Creating or renaming a Bundle from TypeScript, and working with a Bundle's credentials and domains, became supported on 2026-12-22, when version 1.25.0 of the Anthropic TypeScript SDK was released. Read-only repositories for Bundles arrived before that, with version 1.21.0 on 2026-12-14. All of these features belong to Claude Tag Bundles.